**The smallest Claude Code plugin**

The anthropics/claude-plugins-official repository on GitHub contains a plugin called plugin-dev, and plugin-dev contains a skill called plugin-structure, which gives guidance on Claude Code plugin architecture and directory layout. The skill ships three complete example plugins. One of them, in the file minimal-plugin.md, shows the simplest possible Claude Code plugin: a bare-bones sample named hello-world that offers a single command.

The whole of hello-world is two files. The first is the manifest, the JSON file that configures the plugin, kept at `.claude-plugin/plugin.json`. The second is the one command, a markdown file at `commands/hello.md`. Both paths are relative to the plugin's own `hello-world/` directory.

The manifest is as short as a manifest can be. According to the example, a minimal manifest needs only the required `name` field, so the complete file reads:

```json
{
  "name": "hello-world"
}
```

This manifest does not mention the command. The example relies on auto-discovery, which means that Claude Code automatically finds a command placed as a markdown file in the plugin's `commands/` directory. Putting `hello.md` in that directory is what allows Claude Code to find it.

The sample also has no dependencies. It includes no scripts, no hooks and no external resources, so the manifest and the command file are everything that hello-world contains.